"Claude for Nonprofits: An Admin's Guide to Data Handling and AI Policy" is an Anthropic webinar that, among other topics, covers how to think about three kinds of information: donor, client and health information. It also explains where HIPAA-readiness applies, HIPAA being the US law on health information. Of the two Claude plans the webinar discusses, Team and Enterprise, HIPAA-readiness applies to Enterprise only.